Git Credential Manager could stall a Claude Code self-hosted runner before v2.1.229: repository preparation could hang on one of its prompts. The runner's built-in clone and fetch set `GCM_INTERACTIVE=never`, which keeps Git Credential Manager from opening a sign-in dialog, so the credential you configure has to work without one. Self-hosted environments, which run cloud sessions on runners you deploy, are in public beta on Team and Enterprise plans.